**Q: What does Anthropic's general frontend design prompt actually cover? And what does it say about fonts?**

The `<frontend_aesthetics>` prompt, published in Anthropic's November 12, 2025 article "Improving frontend design through Skills," runs about 400 tokens. It gives Claude targeted guidance on four design dimensions: typography, color and theme, motion, and backgrounds. For fonts, Claude is told to pick typefaces that are beautiful, unique and interesting, and to stay away from generic ones, with Arial and Inter named as examples. The typography line reads:

```
- Typography: Choose fonts that are beautiful, unique, and interesting. Avoid generic fonts like Arial and Inter; opt instead for distinctive choices that elevate the frontend's aesthetics.
```